**Is a newer Claude model cheaper to run?**

An upgrade to a newer Claude model may make each task cheaper or more expensive. Anthropic's coding tests found that most upgrades lowered the cost of a solved task, which means not all of them did. The way to know for a given Claude Platform workload is to test the new version on that workload's own tasks first. Judge the result, and any other model choice, by cost per completed task instead of cost per token.